**`desktop_extension_version_uploaded` (Claude Compliance API)**

`desktop_extension_version_uploaded` is an activity type in the Claude Compliance API feed served by `GET /v1/compliance/activities`. It is recorded when a new version of an existing desktop extension owned by an organization is uploaded. The activity includes two strings, `extension_id` for the extension and `version` for the uploaded version, and it may also carry an optional `attestations` array.